**When a thread failure takes down a whole run**

One failed thread does not always end a workflow run in the Claude Managed Agents beta, because the workflow, the multi-agent program written by the session's agent, may handle it. If the program instead allows a failed or uncreated thread to end the run, the outcome is classed as a workflow failure. A failure in the workflow's own code falls in the same class, as does breaking a workflow rule that isn't a limit. In each case `result` is an `error` of type `program_error`.